Every evening Priya promises herself that dinner with her children is off limits for work, and every evening she opens Claude to fix one more line of her bakery's newsletter. Her trouble is tied to a time of day, which makes quiet hours the Claude control that fits. Quiet hours add light friction during windows that a person has set aside for something else. They do not block access: if a wholesale customer needs an urgent reply during dinner, Priya can still continue into Claude. To set them, she opens Settings > Wellbeing in Claude on the web or Claude Desktop (Settings > Time and focus in the older layout), then selects days and start and end times. Quiet hours are in beta on Free, Pro, Max, and Ultra plans.